With her development server running, front-end developer Mei asks Claude Code to look at the page on `localhost` and tell her why the header is missing. Claude says it couldn't fetch the page. A request for the office wiki, which has the one-word hostname `wiki`, fails the same way.

Both failures have one cause. WebFetch, the Claude Code tool that looks something up on a web page, refuses `localhost` and any other hostname without a dot. Local servers and many intranet servers fall into that group.

The Bash tool, which executes shell commands in Mei's environment, is the right route. She asks Claude to reach the server with `curl` through the Bash tool, and Claude runs a command such as this one:

```bash
curl http://localhost:3000
```

The same request, with the wiki's address, works around the refusal for the intranet server.